**Q: tmux `allow-passthrough`: `on` or `all` for Claude Code hook notifications?**

It depends on which panes should be able to send sequences. When Claude Code runs inside tmux 3.3 or later, the OSC escape sequences that a hook returns in its `terminalSequence` JSON field reach your terminal application only with `allow-passthrough` turned on. The two values differ in scope:

* `on` lets only the panes that tmux is showing send sequences.
* `all` also covers other panes in a session you're attached to, and it requires tmux 3.4 or later.

Choose `all` if you want alerts from a Claude Code pane that isn't currently showing. Either way, the option applies to every program running in those panes, not only to Claude Code.